# Timeline: how GitLab's use of Claude expanded

Anthropic's Claude Enterprise case study on GitLab gives the order of these stages without attaching dates to them. It describes GitLab, a medium-sized North American software company, as the leading AI-powered DevSecOps platform.

**Stage 1: Claude in the product.** GitLab started by integrating Anthropic's API, which added Claude to GitLab's product offerings.

**Stage 2: wider use.** After that first integration, GitLab steadily expanded its use of Claude across the organization.

**Stage 3: Claude for Work for internal staff.** The company then adopted Claude for Work (the Claude Enterprise plan), bringing AI capabilities to internal team members in a variety of functions. Its goals were high-quality content, deeper insight from data and faster sales cycles. According to the case study, features like SSO (single sign-on) greatly streamlined this rollout, because they made controlling team member access to Claude both easier and more secure.

**Stage 4: intentions at the time of the case study.** GitLab was eager to build Claude further into its products through the Anthropic API and to drive adoption internally. Taylor McCaslin, GitLab's product lead for AI and ML tech, saw the partnership with Anthropic as a key driver of that future. McCaslin said: "Anthropic is a leader on the model development front, particularly at the speed of releasing models. The models are constantly getting better, faster, and cheaper."